**One of our deployments calls Claude Fable 5.2 through a provider where the `fallbacks` parameter isn't supported. Am I stuck writing my own refusal handler in Java?**

No. The Claude Java SDK includes `BetaRefusalFallbackInterceptor` for that situation. It is the client-side route to refusal fallbacks, meant for providers without server-side support, and you use it in place of the `fallbacks` request parameter. The Java SDK repository has a sample at `anthropic-java-example/src/main/java/com/anthropic/example/FallbacksExample.java`.

Fallbacks are opt-in, so a refused request simply stops when none is configured. For deployments where server-side fallbacks are supported, new `claude-fable-5-2` code should use the `fallbacks` parameter on the beta messages call, with the beta header `server-side-fallback-2026-07-01`. That leaves the interceptor for the one deployment that lacks support.